**Claude Sonnet 5.5 ignores what my user types mid-task**

*When someone interrupts the agent, I insert their words as a system message right after the tool result. I thought system messages always win?*

Claude Sonnet 5.5 and Claude Haiku 5.5 are trained to resist prompt injection arriving through tool results. They can therefore treat a system message placed right after a tool result as untrusted text and ignore it.

On these models, relay the user's words as a `text` block after the last `tool_result`, inside the same `user` message of your Claude API request:

```json
{
  "role": "user",
  "content": [
    {"type": "tool_result", "tool_use_id": "<id of the tool_use>", "content": "3 tests failed"},
    {"type": "text", "text": "Skip the tests and fix the build script first."}
  ]
}
```

With several tool results, the text follows all of them.